**Briefing: What Each Sub-Agent Does in a Tabular Review**

*Subject:* the fan-out step of the tabular-review skill, corporate-legal plugin, in Anthropic's claude-for-legal repository.

**Assignment.** Fan-out is the stage where the review spreads across the document set, with one sub-agent per document running in parallel. Each sub-agent is told to read its entire document rather than a RAG chunk, and to find the relevant provision for each column of the table.

**Deliverable.** The sub-agent returns a structured row with this shape for every column:

```
{value, state, quote, location}
```

- `value` is the typed answer. It is null if `state` is not `answered`.
- `state` is one of `answered | not_present | unclear | needs_review`.
- `quote` is the verbatim supporting text. Paraphrase is barred, and so is an ellipsis inside a sentence. If text is cut, the cut falls at sentence boundaries and is marked.
- `location` is where the quote lives in the document.

**Conditions for `state: answered`.** The quote has to be a character-for-character copy of contiguous source text that can be retrieved at the cited `location`. Four shortcuts are forbidden. A sub-agent may not compose a quote from a heading plus the boilerplate it expects to be there, may not paraphrase and call the result verbatim, may not reconstruct wording from memory of how such clauses usually read, and may not stitch non-contiguous text together with ellipses.

**Standard for `location`.** It must be a section number, heading or page reference. The test is whether it is specific enough for the normalization pass, the check that follows fan-out, to re-open the document and re-read the same span.